An astronomy club shares one telescope among dozens of members, and a script asks Claude Opus 4.5 to build the season's observing calendar. After the developer raised the reasoning allowance to 48,000 tokens, some runs began timing out, and a home-made retry loop only repeats the wait.

The script uses extended thinking, a legacy mode in which each request sets a `budget_tokens` value that Claude thinks against before answering. Larger budgets add latency. For budgets over 32,000 tokens, the requests should go through batch processing to avoid timeouts. At 48,000 the calendar job is past that line, so it belongs in a batch, with `max_tokens` still set higher than the budget.

Since larger budgets bring diminishing returns, `usage.output_tokens_details.thinking_tokens` is worth checking to see how much Claude used. Extended thinking is deprecated, and Claude 4.7 and later models don't support it.